Marta leads a small backend team and is tired of clicking approve every time Claude wants to run a shell command during a long refactor in the Code tab of Claude Desktop. The permission mode that fits is **Auto**. In it Claude runs without routine permission prompts, while a background classifier checks that actions such as most shell commands and network requests align with her request.

Her team uses the Anthropic API, where auto mode is open to all users. The session needs a supported model: Claude Opus 4.6 or later, Sonnet 4.6 or later, Haiku 5.5, or a Fable model. Marta selects one of these and picks **Auto** in the mode selector under the prompt box.

One more thing can remove the option: an organization administrator can switch auto mode off through the `disableAutoMode` key in managed settings.